`API key is invalid.` is a 401 message from the Claude Compliance API, returned with the type `authentication_error`. It means that the value sent does not match any usable key, for example because the key was truncated or altered when it was stored. To fix it, compare the value that the client sends with the secret saved when the key was created. The full secret is displayed only once, so a wrong stored copy calls for creating a new key.